The version string `ip_ranges_version` in the Claude Admin API's IP allowlist endpoints (beta) depends on the ranges alone, so identical lists share it whether the allowlist is on or off. A write refused with 409 `ip_allowlist_version_mismatch` carried a version that doesn't match the stored list. Read again, reapply the change and resend, as in this Python SDK example, which adds a range:

```python
import anthropic

client = anthropic.Anthropic()

current = client.beta.organization.ip_allowlist.retrieve()
client.beta.organization.ip_allowlist.update(
    ip_ranges=[*current.ip_ranges, "2001:db8::/48"],
    ip_ranges_version=current.ip_ranges_version,
)
```

The other conflict, 409 `ip_allowlist_busy`, means that another change to the organization was in progress. Wait a few seconds and send the request again.